`allowed_domains` is a setting on the Claude Managed Agents web tools, `web_search` and `web_fetch`, and it takes the sites a tool needs when those are known in advance. If the environment's networking is `limited`, the same sites must also appear in the environment's `allowed_hosts`. That second list has a wider effect: any host placed in `allowed_hosts` becomes reachable from the sandbox as well as from the web tool.